On a gardening retailer's site, plant care advice appears in a narrow panel next to each product. Replies from Claude Opus 4.8 to broad questions overflow the panel, so the developer has been cutting the text off after a fixed number of characters, sometimes mid-sentence.

Prompt tuning addresses the length where it originates. Claude Opus 4.8 chooses response length from its estimate of task complexity, so a product that depends on a particular style or verbosity might need to state what it wants. To bring verbosity down, the developer can add an instruction like this one to the prompt:

```text
Provide concise, focused responses. Skip non-essential context, and keep examples minimal.
```

The instruction asks for shorter, complete answers by naming what to trim: background that the shopper doesn't need and extra examples.